Ingrid administers the Azure environment of an engineering firm, where Claude is used through Microsoft Foundry. She is adapting a cleanup script that was written for `api.anthropic.com`, and she needs to know how the address and the login line change when removing a file.

On Microsoft Foundry, the Delete File call of the Files API (in the beta reference) is sent to her Foundry resource's own host, under the `/anthropic` prefix. The key goes in a header named `api-key`, where the `api.anthropic.com` version uses `Authorization: Bearer`:

```bash
curl https://$ANTHROPIC_FOUNDRY_RESOURCE.services.ai.azure.com/anthropic/v1/files/$FILE_ID \
    -X DELETE \
    -H 'anthropic-version: 2026-10-21' \
    -H "api-key: $ANTHROPIC_FOUNDRY_API_KEY"
```

Ingrid fills `ANTHROPIC_FOUNDRY_RESOURCE` with the resource that starts the hostname, `ANTHROPIC_FOUNDRY_API_KEY` with the Foundry key and `FILE_ID` with the file's ID. The `DELETE` method and the `anthropic-version` header stay as they were.